Organism and data type are the two properties of a study on which Claude is told to base its genome and pipeline suggestions when helping with public sequencing data. When the data has been fully prepared, Claude is directed back to the main SKILL.md workflow. Both directions appear in the GEO/SRA reference that accompanies the nextflow-development skill in Anthropic's bio-research plugin.